Connecting to Claude on Microsoft Azure AI Foundry with Azure AD (Microsoft Entra) instead of an API key takes four statements in TypeScript. Create a credential, define the scope, combine the two into a token provider, and pass that provider with your Foundry resource name to the `AnthropicFoundry` constructor from `@anthropic-ai/foundry-sdk`. The `apiKey` option is left out.

```ts
import { AnthropicFoundry } from '@anthropic-ai/foundry-sdk';
import { getBearerTokenProvider, DefaultAzureCredential } from '@azure/identity';

const credential = new DefaultAzureCredential();
const scope = 'https://ai.azure.com/.default';
const azureADTokenProvider = getBearerTokenProvider(credential, scope);
const client = new AnthropicFoundry({ azureADTokenProvider, resource: 'example-resource' });
```